Getting a first Claude reply in a Swift app through Apple's Foundation Models framework takes a session whose model is Claude. The development example below reads an API key from the `ANTHROPIC_API_KEY` environment variable and prints the answer:

```swift
let model = ClaudeLanguageModel(
  name: .sonnet5,
  auth: .apiKey(ProcessInfo.processInfo.environment["ANTHROPIC_API_KEY"] ?? "")
)
let session = LanguageModelSession(model: model)
let response = try await session.respond(to: "Suggest a name for a hiking app.")
print(response.content)
```

The type passed as `model:` is `ClaudeLanguageModel`, where use of the beta package Claude for Foundation Models begins.